**Is the beta flag for Claude's context editing just called "context-editing"? I'm writing the request in TypeScript.**

The header's name differs from the feature's name: the beta header for context editing is `context-management-2025-06-27`. With the Anthropic TypeScript SDK, you pass that string in the `betas` array of `client.beta.messages.create()`, next to `model`, `max_tokens` and `messages`:

```typescript
const client = new Anthropic();
const response = await client.beta.messages.create({
  model: "claude-opus-5-6",
  max_tokens: 1024,
  messages: [{ role: "user", content: "Explain what a closure is" }],
  betas: ["context-management-2025-06-27"]
});
```

Context editing is a beta feature, which is why the call goes through the client's `beta` property. Copy the header exactly, including its date suffix.